**Reading `tool_use ids were found without tool_result blocks immediately after`**

This text is part of a Claude API error with two causes. Either some `tool_use` IDs (Claude's tool calls) have no matching `tool_result`, or a `tool_result` is not the first content block in the user message. To resolve it, return one `tool_result` for every `tool_use` block in the assistant response, and place those blocks before any text.